**Q: Does Anthropic have a proper course for researchers, and do I get a badge at the end?**

There is a course, but no badge. AI Fluency for Scientists (beta) is a Claude Academy course, built as a structured program that teaches scientists how to approach their work in an AI-fluent way. It has 40 lessons and takes about 3 hours in total. The course offers no completion badge, so finishing it will not give you one to display. Its intended audience is working scientists in the life sciences, and most of the lessons are hands-on exercises that you do in Claude.